**Q: I've been an illustrator for fifteen years, and a friend mentioned that Claude Academy's creative course has a term for what sets a piece apart. What is it, and how is it defined?**

The term is Distinctiveness. In Claude Academy's AI Fluency for Creative Work course, it is one of three dimensions of the Creative Value Lens, a tool for naming the kinds of value creative work produces. Distinctiveness is whatever makes a work unlike any other work. For one of your illustrations, you would identify what that particular image has that no other piece shares. It sits alongside Creative Expression, meaning the experience the work produces, and Human Connection, meaning the relationship the work facilitates.